The organization-wide monthly spend limit on Claude Team and seat-based Enterprise plans caps total spending on usage credits, the paid usage past seat limits, for the whole organization, regardless of individual or seat limits. Owners find it in Organization settings > Usage, where the Usage and spend limits section shows the current limit or Unlimited. Clicking "Adjust limit" opens a modal: enter an amount and click "Set spend limit", or click "Set to unlimited" to remove the cap. Changes take effect immediately.